The mid-conversation system message pattern in the Claude API has two parts. Top-level `system` stays byte-identical and carries the `cache_control` breakpoint for prompt caching. The new operator instruction is appended after the history as a `role: "system"` entry. It needs a supporting model, such as Claude Opus 5, and no beta header.

```json
"system": [{"type": "text", "text": "<stable core>", "cache_control": {"type": "ephemeral"}}],
"messages": [
  ...history,
  {"role": "user", "content": "..."},
  {"role": "system", "content": "Terse mode enabled - keep responses under 40 words."}
]
```